`last_error`, nested under `delivery_health.traces` in the Anthropic Terraform provider's `anthropic_beta_telemetry_destinations` data source, is a message describing the most recent failed delivery to a telemetry destination. It never contains the endpoint's response body, a header value, a network address or TLS details. The OpenTelemetry export guide explains the likely cause of each error.